**Q: I'd guess that when DoorDash teams share what they do with AI tools, leadership mostly wants the success stories. True?**

That isn't what DoorDash co-founder and CTO Andy Fang described. Talking with Boris Cherny, creator of Claude Code at Anthropic, in an Office Hours conversation, Fang said each team needs its own channels and forums where people feel comfortable sharing both wins and shortcomings. He said that showing a failure is just as important as showcasing something cool. His two examples were a workflow someone tried that didn't work and an integration that "wasted a bunch of tokens," meaning it used up model usage. Fang presented this as a mindset he had tried to encourage across the organization, and he wanted people to feel comfortable sharing that kind of result too.